Export in Claude produces a file whose format matches the kind of artifact. A deck can be exported to PowerPoint or Google Slides, and a doc to Word or Google Docs. A sheet comes out as Excel or CSV, a whiteboard as PNG, and an animation as MP4. To get any of these files, open Share or the artifact's title menu and choose Export.